Early in a session, a grant-writing assistant shortened its history with compaction on demand, so `messages` now include the `compaction` block that it returned. Later, Claude started a slow funding-database search whose call got a running result (`status: "running"`) and then a late result. Now the developer finds both ways of shortening the chat refused by the Claude Messages API.

Setting the `compaction` parameter returns the 400 error `` `compaction` cannot be used with a running or late `tool_result` ``. Compaction at a token threshold, a `context_management` edit, is rejected as well because of the existing block.

Turning the async calls into ordinary calls makes the parameter usable again. End each running call, replace each async call's first result with one final result, and remove the late results. These edits invalidate the prompt cache from the first edited message on, and with thinking blocks they can fail the prefix check.